**Question:** Claude Sonnet 3.7 deprecation: what date was it announced?

**Answer:** October 28, 2025. That was the day Anthropic announced the deprecation of the Claude Sonnet 3.7 model. People sometimes confuse it with another event from the same date, the retirement of the Claude Sonnet 3.5 models, after which all requests to Sonnet 3.5 returned an error. For Sonnet 3.7, the October 28 news was the deprecation announcement only. If you keep a model lifecycle table, record that date as "deprecation announced" for Claude Sonnet 3.7 and as "retired" for Claude Sonnet 3.5.